`vault.archived` and `vault.deleted` are Claude Managed Agents webhooks (beta) that can arrive with companion events. Archiving a vault also emits `vault_credential.archived` for each credential inside it, and deleting one emits `vault_credential.deleted` per credential. Those two credential events fire as well when a credential is archived or deleted directly. Creation has its own pair, `vault.created` and `vault_credential.created`.